**I just created an app for signing in with Claude. How do I get a refresh token? I figured every scope was enabled from the start.**

Only three are. An app created for signing in with Claude (beta) begins with `openid`, `email` and `profile` turned on. The scope you need, `offline_access`, takes an extra step: open the app's **Permissions** tab and turn on **Offline access** before you request it.

After that, include `offline_access` in the `scope` of your authorization request, for example `openid email offline_access`. The app then receives a refresh token that represents the other scopes you requested. The token response contains `refresh_token` only when the sign-in included `offline_access`.